**Is the read scope enough for a tool that only downloads project attachments?**

*It never removes anything today, though we might add cleanup later.*

Yes. On a Compliance Access Key, `read:compliance_user_data` covers retrieval of claude.ai chats, files, projects and project attachments through the Compliance API. A download-only tool needs nothing more. The second scope, `delete:compliance_user_data`, matters only for the delete endpoints, and those require it on top of the read scope, so your future cleanup job would need a key that holds both. Check your organization type before building: this group of endpoints is available only to Claude Enterprise organizations.